Two colleagues building a log anomaly detector for a telecom carrier disagree during code review. One has hard-coded the string `claude-mythos-5` in every request. The other wonders whether such a name always points at one fixed build or could be a nickname for something that changes, and proposes running experiments to find out.

Before experimenting, they should read "Model IDs and versioning" in the Claude Platform documentation: https://platform.claude.com/docs/en/about-claude/models/model-ids-and-versions. That page explains how model IDs, aliases, and pinned snapshots work, which are the three ideas their argument turns on.

The string itself is correct for Claude Mythos 5 on the Claude API, on Microsoft Foundry, and on Claude Models on Google Cloud (both Google managed and Anthropic managed). Amazon Bedrock uses `anthropic.claude-mythos-5`. Claude Mythos 5 requires verification through one of Anthropic's verification programs.